When a decoded Claude Tag identity token shows a claim beyond the documented set (`iss`, `sub`, `aud`, `iat`, `nbf`, `exp`, `jti`, `tenant`, `agent_id`, `profile_id`, `platform`, `slack_workspace_id`, `slack_channel_id`), the verifier should skip it. Access must not be granted or denied on its value, and the code must not require it to exist. Such fields can be Anthropic's internal audit claims, or additions Anthropic makes to the token later.